After uploading a plugin build, a travel agency's CI job sleeps for a fixed minute and hopes the automated file check has finished. Sometimes it has not.

Polling fits better. With content scanning turned on in claude.ai, uploads through the Plugins API for Claude Enterprise are scanned in the background, and the result appears on the version:

```
GET /v1/organizations/plugins/{plugin_id}/versions/{version}
```

A `content_scan` of `null` means the version was not scanned, so there is nothing to wait for. Otherwise, the job reads the version again every 30 seconds until `content_scan.status` is no longer `processing`.

Most scans complete in about 1–2 minutes, so a one-minute sleep can end too early. The API sets no time limit on a scan, which means the loop needs a cutoff of its own, such as 15 minutes.